A developer is moving a recipe-suggestion app from Amazon Bedrock to Claude Platform on AWS, the offering where Anthropic operates the inference stack and AWS handles authentication and billing. Her configuration file holds model names with an `anthropic.` prefix, and she has started writing a helper that builds ARNs for the new endpoint.

She can delete the helper. Model IDs on Claude Platform on AWS are identical to those of the first-party Claude API, so Claude Opus 5.6 is simply `claude-opus-5-6`. Bedrock-style ARNs and the `anthropic.` prefix have no place in the request. With the Python SDK's `AnthropicAWS` client (in beta), the call looks like this:

```python
from anthropic import AnthropicAWS

client = AnthropicAWS()

message = client.messages.create(
    model="claude-opus-5-6",
    max_tokens=1024,
    messages=[{"role": "user", "content": "Suggest a dinner using lentils."}],
)
```